# Browser or Command Line: Choosing an MCP Inspector Mode

The maintainers of MCP publish the MCP Inspector so that developers can test an MCP server's tools on their own computers. It runs in two modes. Neither needs a prior install, since `npx`, which comes with Node.js, fetches and launches the Inspector in a single step. Use a recent Node.js version, as listed in the Inspector's documentation.

The abilities are the same in both modes. After connecting to a server, you can list its tools, call any of them with your own inputs, read the exact response, and see the server's log. The modes differ in how you start them and where the information appears.

| | Browser | Command line |
|---|---|---|
| How to select it | Default | Add `--cli` after `inspector` |
| Tool list and call results | Tools tab | Printed |
| Server log | Console tab | Terminal |

**Choose the browser** if you want the tools and results in one tab and the log in another. For a Python server:

```bash
npx @modelcontextprotocol/inspector python path/to/server.py
```

**Choose the command line** if you prefer to work in the terminal. This mode handles one request at a time.

Knowing where the log is matters most when a failed call doesn't explain itself. Suppose a room booking server depends on a booking API that is down. A call to its `find_available_rooms` tool returns nothing more than "Error executing tool find_available_rooms". The reason, "All connection attempts failed", appears in the server's log, so a browser user opens the Console tab and a command-line user reads the terminal.